# Briefing for a new Owner: your part in Claude Enterprise MCP tunnel token replacement

As an Owner or Primary Owner in claude.ai, you will be asked for new connect tokens by the people who operate your organization's MCP tunnels. A connect token is the credential that the tunnel client in each install of the tunnel stack reads at startup. You act at the beginning and at the end of a replacement, and the operators work in between.

Start by asking why the token is being replaced. If it leaked, the routine steps below don't apply, and the leaked-credential response takes their place. This is true for research preview tunnels as well.

Next, open the tunnel's page from **Organization settings > Tunnels** and look at it. A **Beta** badge, the words **Beta token**, or a missing **Connect tokens** section tells you that this is a research preview tunnel. In that case, the guidance on upgrading from research preview is read first.

For a routine replacement, you have three things to do:

1. Create a token under **Connect tokens**, and put the date in its name because every token needs a name of its own.
2. Send the value through your secrets manager. You will see it only once.
3. Leave the old token active.

The third item matters because revoking a token disconnects every install that is still using it. The operators now move each install to the new token. Your final task, revoking the old token, waits until they confirm that no install uses it any longer.